`GET /v1/organizations/analytics/cost_report` is the legacy Claude Enterprise cost report endpoint, which returns cost in USD over a date range. It is available to organizations on a Claude Enterprise plan and needs an API key with the `read:analytics` scope. A request may carry an `anthropic-version` header, which is optional. The response has five top-level fields: `data` (the time buckets), `data_refreshed_at`, `has_more`, `next_page` and `organization_id`.

```bash
curl -G https://api.anthropic.com/v1/organizations/analytics/cost_report \
    -H 'anthropic-version: 2026-10-21' \
    -H "Authorization: Bearer $ANTHROPIC_API_KEY" \
    -d 'starting_at=2026-09-01T00:00:00Z'
```